Kofi chairs a neighborhood sports league and has a clear idea for a scheduling app. What stops him is the machinery behind it. He has never set up a server and has no wish to learn just to post match times.

With the Macaly Cloud plugin for Claude, that part falls to Macaly. The company provides three pieces: the cloud development environment where the project is built, the database that holds its data, and the production hosting that runs the published version. Because Macaly supplies all three, users can build and run a project without setting up their own servers. Kofi's part is to describe the scheduling app to Claude, which can create it, save its data in the database, and publish it at a URL he can share with the teams.